Daniel, a founder building a negotiation trainer, has a spreadsheet of model prices and no clear way to judge which model sounds like a believable counterpart.

Yoodli's selection process shows one approach. According to Anthropic's case study, the AI roleplay company chose Claude for conversational quality, and cost wasn't the deciding factor. "Claude felt the most human and realistic out of the box compared to other models we tested," said CTO Derek Sessions.

Testing went beyond engineering. Yoodli's go-to-market team spent a lot of time trying the roleplays, and Sessions said it quickly became obvious which models produced the most realistic conversations. Sales leaders who reviewed transcripts and joined sessions themselves could tell which model gave the most believable interactions. In several cases, customers chose Yoodli specifically because of the roleplay quality.